An engineering manager has a long style guide and wants Claude to have the main rules at hand, with the full detail stored separately. The sample `coding-standards` skill shows this arrangement for domain knowledge. It is in the `code-quality` template of the create-cowork-plugin skill, from the cowork-plugin-management plugin in Anthropic's knowledge-work-plugins repository. Its frontmatter includes `metadata` with a `version`:

```yaml
---
name: coding-standards
description: >
  This skill should be used when the user asks about "coding standards",
  "style guide", "naming conventions", "code formatting rules", or needs
  guidance on project-specific code quality expectations.
metadata:
  version: "0.1.0"
---
```

The body lists core rules, such as camelCase for variables and functions and a maximum line length of 100 characters. It also gives an import order: external packages, internal packages, relative imports, and type-only imports last. The complete style rules by language sit in `references/style-rules.md`, which the skill points to under "Additional Resources".